**Questions and answers: what `response.usage` tells a team about Claude API costs**

*Why collect usage logs before ranking ways to save?*
Cache hit rate, the split between input and output tokens, and spend on thinking tokens are all guesses when they are read out of source code. One representative day of `response.usage`, logged per request, replaces those guesses with measurements. The data already exists in the application's logs, so gathering it adds nothing to the API bill.

*How can thinking spend be separated from the rest of the output?*
Read `usage.output_tokens_details.thinking_tokens`. The field meters thinking directly, which removes the need to infer it. It helps only where the response carries it, so log analysis has to allow for records in which the field is absent.

*Are the top-level counts the whole story for a request?*
They are incomplete when the request ran a server-side step. Compaction is one such step, and its tokens are itemized under `usage.iterations`. The correct accounting adds up the iterations and does not rely on the top-level numbers alone.

*What if the application never recorded usage?*
The cost profile proceeds on an estimate taken from the request-building code: prompt and tool schema sizes, loop depth, `max_tokens`, existing `cache_control` breakpoints. Adding the logging goes on the list of changes as a free win, the class of change that gives up no output quality.

*Which day should be sampled?*
A representative one. The sample stands in for the application's normal traffic when the cost levers are ranked, and its existence also decides which unit the savings may be quoted in.